**How does a run of the aia-generation skill end? Does Claude decide what we do next?**

Claude lays out options and the lawyer chooses. The aia-generation skill in the ai-governance-legal plugin of Anthropic's claude-for-legal repository closes an AI impact assessment with a next-steps decision tree, following the `## Outputs` section of the plugin's CLAUDE.md configuration file. There are five default branches: draft the X, escalate, get more facts, watch and wait, and something else. The skill describes these as "a starting point, not a lock-in," so Claude is meant to customize them to whatever the skill just produced. In the skill's words, "The tree is the output; the lawyer picks."